A lab manager is about to wipe and reassign the workstation of a postdoc who has left. He assumes that the postdoc's AI-assisted research sessions sit safely in an online account somewhere, so he hasn't copied anything.

That assumption is wrong for the Claude Science desktop app. The app keeps conversation history, project files and artifacts, saved memory, most settings, and stored credentials in a local folder on the computer that runs it. Anthropic doesn't host that folder and doesn't sync it, so the manager should treat the workstation as the home of this work and hold off on wiping it. Since access to the standalone app ended on December 16, 2026 (January 8, 2027 for Enterprise), saved work also has to be added to Claude by hand at claude.ai/move-claude-science.